# Anatomy of the Earnings Update Report

An earnings update, as the earnings-analysis skill in Anthropic's `anthropics/financial-services` repository defines it, is a DOCX document of 8-12 pages. Step 13 of the skill's workflow instructs Claude to create it with the DOCX skill and points to `report-structure.md` for complete page-by-page templates and formatting requirements.

The report opens with its conclusions. Page 1 carries the earnings summary and quick takeaways, and Pages 2-3 follow with detailed analysis of the results. Key metrics and guidance, meaning the company's own outlook, occupy Pages 4-5. The investment thesis is updated on Pages 6-7, and Pages 8-10 present valuation and estimates. Pages 11-12 are reserved for an appendix, which is added only if needed.

Three kinds of supporting material accompany the prose. All 8-12 charts are embedded throughout the document. Between one and three summary tables are added. A complete sources section, with clickable hyperlinks, lists the materials used.

Several of these construction rules return later as formatting checks in the skill's pre-publication quality checklist. That list asks whether Page 1 has a summary box and key bullets, whether every table has a source line, and whether all figures are numbered and captioned. It also confirms that the estimates table shows old versus new values, that 8-12 charts are embedded throughout, and that the report runs 8-12 pages, described as "not too long, not too short."